**Q: I only want my Zoom chatbot to say "Hello". What shape does the message have to take?**

A bare `{ "text": "Hello" }` is wrong, according to the Zoom plugin's Team Chat troubleshooting guide in Anthropic's knowledge-work-plugins repository, which counts an incorrect content format among the common reasons messages don't appear in Team Chat. The text goes inside a `content` object, whose `body` is an array, and the entry in that array has `"type": "message"` together with the `text`. The guide's correct format is:

```javascript
{
  "content": {
    "body": [
      { "type": "message", "text": "Hello" }
    ]
  }
}
```